`protocol_complete.md` is the file that holds every protocol section combined, and it is produced by step 5, Concatenate. Just before it, assessments, statistics and regulatory material are drafted as sections 9-12 in `04_protocol_operations.md`, the output of step 4, Operations. Both steps belong to the Clinical Trial Protocol skill, part of the Claude for Healthcare plugin in the anthropics/healthcare repository.